Three complaints arrive about a coding agent that maintains a public library's lending software on Claude Fable 5.2. It pastes in copies of existing functions and lists bugs without fixing them. It shows nothing on screen for long stretches. It also spins up more helper agents than a small ticket calls for.

Anthropic's prompting guidance for Claude Fable 5.2 pairs each symptom with its own fix. When a coding agent copies existing code, or reports problems and leaves them, say who owns the code. When long agentic turns look silent, keep users informed during those turns. When sessions start more subagents (helper agents) than the task needs, set expectations for subagents. Any resulting edit to the system prompt or a tool description should go into new conversations only, because resuming a stored conversation after changing `system` or `tools` can fail the prefix check and return a 400 error.